The backend of a property management app wakes up only when a notification arrives, then looks for work that its maintenance agent requested. Since the agent started working in the background, some plumber bookings never get noticed. After a server restart, requests made during the downtime are also lost.

Both symptoms come from how async tools work in Claude Managed Agents (beta, header `managed-agents-2026-04-01`). Async tools let the agent continue while tool calls run, so the session stays `running` and a webhook for a call might never come. Waiting for a webhook is therefore not a reliable way to find calls. The client should keep an event stream open, or also list the events of `running` sessions.

Reconnection needs a change too. A client that skips earlier events when it reconnects misses pending calls. It has to answer the calls that the agent made while it was away.